**Checklist: before and after handing findings to product engineers**

This checklist is based on Anthropic's guide "Using LLMs to secure source code" (May 27, 2026). Multiple security teams told Anthropic that engineers who receive mostly non-exploitable findings lose trust in the reports and give up.

**Before sending**

- [ ] Duplicates are merged. The guide counts as one finding a single root cause described in different words, one vulnerability seen at several call sites, a missing global protection such as an auth check listed per endpoint, and a cause flagged alongside its consequence in the same path.
- [ ] Distinct bugs remain separate. These include different vulnerability classes sharing a file, different variables reaching different sinks, two independent bugs inside one helper, and a check missing on two endpoints where each requires its own fix.
- [ ] The model wrote its answer to every severity question before choosing a score, which prevents anchoring on the bug class, as in "SQL injection, so critical".
- [ ] Thresholds suit the system. The starting point is low for local-only or three or more preconditions, medium for an authenticated path or one or two preconditions, and critical or high for unauthenticated remote access with zero preconditions.
- [ ] Critical and high findings come first, as those teams do to avoid overwhelming engineers downstream.
- [ ] The existing backlog has been considered. Other teams aimed the model at open findings from prior scanners, prior models and bug-bounty intake, and cleared hundreds of stale items in days.

**While patching**

Patching is the step that closes the find-and-fix loop.

- [ ] The threat model is updated from verified findings, including trust boundaries or components needing more scrutiny.
- [ ] Past findings are fed into the next scan's context, so each cycle hardens the codebase and better informs the following scan.